`thinking.display: "omitted"` was introduced for extended thinking on the Claude API on March 16, 2026 as a speed option. Leaving thinking content out of responses made streaming faster, but billing was unchanged, so it did not lower cost.

```
thinking.display: "omitted"
```

With this value set, thinking blocks were still returned. Their `thinking` field was empty, and their `signature` was preserved for multi-turn continuity.